`POST /oauth/token` is the token-exchange step of the Zoom OAuth PKCE (Proof Key for Code Exchange) flow, as the PKCE guide of the Zoom plugin in anthropics/knowledge-work-plugins lays it out. The app sends the authorization code along with the original `code_verifier`, the random secret it generated at the start, to prove possession:

```
POST /oauth/token
  code={CODE}
  code_verifier={ORIGINAL}
```

Zoom checks that `SHA256(code_verifier)` equals the `code_challenge` it stored during authorization, and only then returns tokens.